**Claude API bash and text editor tools: who runs the command, and who remembers the session?**

Your application does both. The bash tool (`bash_20250124`) and the text editor tool (`text_editor_20250728`) are client-executed, meaning that the work happens in your code. Each call follows three steps:

1. Claude returns a `tool_use` block that describes the action it wants.
2. Your code carries out that action locally, such as running a shell command or editing a file.
3. You send the outcome back as a `tool_result`.

The Claude API is stateless, so it holds no shell session or filesystem for these tools from one turn to the next. Keeping the shell session alive and the files in place between turns is your application's job.